`/<plugin>:cold-start-interview` is the setup command for a plugin in Anthropic's Claude for Legal collection. For the `privacy-legal` plugin it looks like this:

```
/privacy-legal:cold-start-interview
```

The quick-start version of the interview takes 2 minutes, and the full version takes 10-15 minutes. It has to be run before any other command of the plugin. A plugin that responds with "Run setup first" is indicating that this interview has not yet been done.